**Q: A user hit "stop" while my client was waiting on a slow call to an MCP stdio server. Is there a stream I close to abort it?**

A: There isn't one to close. The stdio transport of the Model Context Protocol (MCP), specification version 2026-07-28, is a single shared bidirectional channel, so individual requests have no stream of their own. To cancel an in-flight request, the client MUST send a `notifications/cancelled` notification that references the request's ID. The server then has two obligations of different strength. It SHOULD stop work on the cancelled request as soon as practical, and it MUST NOT send any further messages for that request.